# Shutdown procedure: ending workflow runs cleanly, in order

Use this sequence when a Claude Managed Agents (beta) session has open dynamic workflow runs and you want them ended. A run is an execution of a workflow the agent wrote, carried out by its own threads. The procedure assumes that you have already sent `user.interrupt` to stop the agent's turn.

1. **Find the waiting tool calls.** The interrupt doesn't necessarily clear them. A run thread's tool call might still wait on your client, and each one needs an answer.
2. **Deny calls that ask for confirmation.** Denial is how such a call is cancelled.
3. **Return an error for allowed custom tool calls.** Send the tool's result with `is_error` set to `true` and a text in `content` that gives the reason, such as "Cancelled: the job is being shut down."
4. **Check the budget.** If the session is `idle` with `budget_reached`, raise or remove the budget.
5. **Ask the agent to stop.** Send a `user.message`:

```text
Stop all of your open workflow runs.
```

6. **Confirm.** Each stopped run ends with `result.type: "stopped"`.

**Why the order matters.** Step 5 is the only step that leads to a stop, since no event you send ends a run directly. A `user.message` returns 400 in two idle states. In `requires_action`, steps 1 to 3 clear the block. With async tools the message is usually accepted even then, but the calls still need answers. In `budget_reached`, step 4 clears it.